Data files through code execution is a Claude Platform cost lever that improved cost, speed and accuracy together in Anthropic's test. On a data task of 25 questions, measured with prompt caching turned off, it saved 92%. The run finished faster, and the number of correct answers rose from 7 to all 25.